**Running sessions without git credentials in the runner image**

An operator who wants to leave SSH keys, credential helpers, and `.netrc` files for sessions out of a Claude Code self-hosted runner image can have Anthropic handle git instead. For a session created by a user and served by Anthropic, three operations are routed through Anthropic: the runner's clone, the session's fetches, and the session's pushes. Anthropic authenticates to GitHub with the OAuth token it has stored for whoever created the session. This arrangement is named the Anthropic git proxy, or Anthropic-managed git. It belongs to self-hosted environments, a public beta for Team and Enterprise plans.